`v0.2.0` is the first `axt-verify` release that rebuilds leaf version `0x02` of the Access Transparency transparency log (beta). Version `0x01` is handled by every release. A release of this open-source verifier from Anthropic knows only the leaf versions, meaning fixed sets of event fields, that were defined when it shipped. Install a release supporting a new version as soon as it is published, since your log can start writing that version at any time afterward. To print the release you run:

```bash
axt-verify version
```